**So our team of Claude Fable 5.2 agents keeps asking permission for routine work, and I haven't touched the system prompt. Where is that coming from?**

Look at what the agents carry over from past sessions. Cautious instructions can accumulate in memory, notes, and instruction files. Claude Fable 5.2 may follow them closely and request approvals that aren't needed. In early testing, Anthropic saw this mostly when several agents worked together, which matches your setup.

Remove outdated instructions from the agents' context. For example, memory might hold an old "never retry" note that the model keeps following, so delete notes like that once they stop being relevant. Make these removals for new conversations only, and keep your own confirmation step for risky or irreversible actions.